# OAuth sign-in for managed MCP servers in Claude Desktop

A managed MCP server is a server that an administrator adds to Claude Desktop for the whole organization. When a remote one uses OAuth, each user signs in through the browser. The user clicks **Add** or **Connect** and signs in to the server's identity provider, which is the OAuth service that the server's vendor runs (Google or Box, for example). Claude Desktop keeps the resulting token encrypted on that device.

Administrators configure this in the Enterprise Admin Console, reached from claude.ai through **Organization settings**. On the **Connectors** page under **Desktop 3P**, every remote entry under **Managed MCP servers** has an **OAuth** menu. The in-app configuration window offers the same fields. In an MDM or bootstrap configuration, they are the `oauth` keys of a `managedMcpServers` entry.

The least work falls to an identity provider that supports dynamic client registration. With **Auto-register (dynamic client registration)** selected, there is nothing to register at the provider and no field to complete, because Claude Desktop registers itself as a client on each device the first time the user signs in.

Other providers lack dynamic registration and require a client that the administrator registers. The setting is then **Bring your own client**. In the case without a secret, the administrator registers a public OAuth client of the native or desktop application type, gives it the redirect URI `http://127.0.0.1:53280/callback`, and enters its ID in **Client ID**.

Some servers involve no OAuth sign-in. A server that needs no sign-in, or one that authenticates with request headers, keeps the menu at **None**. One further entry in the menu is named **Anthropic-hosted client identity (requires Claude.ai sign-in)**.